**Q: Our Claude Enterprise MCP tunnel has run fine for months. Is there anything in it that can just time out one day?**

Yes, three credentials can. The tunnel stack, the software you deploy to run an MCP tunnel in Claude Enterprise, depends on a connect token, a server certificate, and a certificate authority (CA). When any one of them expires, requests through the tunnel fail. Set a reminder for each credential's expiry date.

Where you find the dates depends on the credential and your certificate option. The connect token's date is always on the tunnel's page in claude.ai. With a setup token or your own CA, the CA's date is also on that page, and the server certificate's date is in your install. With your own server certificate, you set the certificate and CA dates yourself.